**Starting a preview server with a package manager command**

A dev server that launches with a command such as `npm run dev` can be previewed in Claude Desktop's Code tab by splitting that command into two parts. The package manager goes in one field, and the remaining words go in an array of strings. In `.claude/launch.json`, where Claude Code stores preview server settings, those two fields are `runtimeExecutable` and `runtimeArgs`. For `npm run dev`, the entry contains these lines:

```json
"runtimeExecutable": "npm",
"runtimeArgs": ["run", "dev"]
```